Your OAuth app's default workspace setting has two effects in Claude Platform Linked billing (beta). It determines where requests run when they carry a linked customer's access token, the credential that bills only that customer. It also ties those tokens to the workspace's lifetime, since archiving the workspace revokes every token in it. Review the guidance on moving to another workspace before you archive.